Organizing by line of therapy is one of three frameworks that the synthesis phase of the asset-comps workflow (GitHub repository `anthropics/life-sciences`) offers for a competitive map. Its order runs 1L → 2L → 3L → Pipeline, meaning first-, second- and third-line treatments followed by programs in development. The framework is meant for chronic diseases with treatment escalation, with gout and RA as the examples given. It shows the treatment ladder and where the subject asset, the drug the map is about, fits on it.